A contractor named Tomás has inherited a Unity virtual showroom with Zoom video built in. Something happens in the call, the screen doesn't change, and he needs to know what route the news is supposed to travel.

The Video SDK Unity architecture in the Zoom Plugin, a partner-built Claude plugin for planning, building and debugging Zoom integrations, lays out that route as a loop of four steps:

1. The Session Manager Script, the script at the center of the design, calls the Zoom Video SDK Unity Wrapper.
2. The wrapper emits SDK event callbacks.
3. Those callbacks flow back to the Session Manager.
4. The Session Manager updates the Unity scene and UI.

In this design the callbacks have no direct path to the scene; they reach it through the Session Manager. If the showroom follows the architecture, Tomás can check the four links in order to find where the event stops.